Microsoft Foundry (hosted on Anthropic) lists ten models for fallback credit, and Microsoft Foundry (hosted on Azure) lists four. The gap is six models: Claude Fable 5.2, Claude Fable 5.1, Claude Fable 5, Claude Mythos 5.2, Claude Mythos 5.1 and Claude Opus 5.6. Common to both are Claude Opus 5.5, Claude Opus 5, Claude Sonnet 5.6 and Claude Sonnet 5.5. On either hosting option, fallback credit is a Messages API beta that reduces the cost of retrying a refused request on a different model.